# How to track safety enforcement per end customer on the Claude API

This procedure is for companies that run a platform or gateway on the Claude API, or that resell API access. Their traffic comes from many end customers through one organization.

**1. Identify your end customers with user profiles.** User profiles, launched on October 20, 2026, are how you tell Anthropic which end customer each API request is for. Manage them through the `/v1/user_profiles` endpoints, which the Claude SDK and the `ant` CLI both support. The benefit is scope: a safety enforcement action can then land on a single end customer instead of on your entire organization.

**2. Check one customer's standing.** Each user profile carries two fields added on October 21, 2026, `enforcement_status` and `enforcement_actions`. Read them to see whether Anthropic has restricted or banned that end customer, for example when the customer opens a support ticket.

**3. Find every affected customer.** List your profiles and apply the `enforcement_status[]` filter to pick out those with an open restriction or ban.

**4. Get notified of changes.** Organization webhooks, part of the Admin API, let you register endpoints of your own to receive events. The feature is in beta, uses the `webhooks-2026-10-07` beta header, and is managed through the `/v1/organizations/webhooks` endpoints. Two event types exist:

- Anthropic restricts or bans one of your organization's user profiles.
- That restriction or ban ends.

Ask your Anthropic account team for access to organization webhooks before you build on them. Until access is granted, listing profiles with the `enforcement_status[]` filter is another way to learn which customers are currently affected.